Two customers of a theatre lighting-cue service both have a Claude agent labelled "Stage helper". The permissions table uses that label as its key, and the rows have collided.

The label is the `nickname` claim of a workload authorization grant, the short-lived JWT that Anthropic sends on behalf of an agent in Claude Managed Agents (beta, by request). Authorization must not rest on `nickname`. An authorization server identifies the agent by the combination of `iss`, the customer's issuer URL, and `sub`, the agent's identifier:

```json
{
  "iss": "https://identity.anthropic.com/issuers/iss_abcdefghijklmnopqrstuv",
  "sub": "wimse://identity.anthropic.com/issuers/iss_abcdefghijklmnopqrstuv/agent/agent_011CYm1BLqPXpQRk5khsSXrs"
}
```

The fix is to re-key the permissions table on the pair of `iss` and `sub` and to drop the label from every access decision.